**Using the Postgres session store example with the TypeScript Agent SDK: do I have to create the table by hand first?**

No. The reference `PostgresSessionStore` for the Claude Agent SDK for TypeScript has an `ensureSchema()` method, an idempotent `CREATE TABLE IF NOT EXISTS`, so calling it again is harmless. The adapter is backed by `pg` and takes a connection pool. Await `ensureSchema()` before passing the store to `query()`:

```typescript
import { Pool } from 'pg'
import { query } from '@anthropic-ai/claude-agent-sdk'
import { PostgresSessionStore } from './PostgresSessionStore.js'

const pool = new Pool({ connectionString: process.env.DATABASE_URL })
const store = new PostgresSessionStore({ pool })
await store.ensureSchema()

for await (const message of query({
  prompt: 'Hello!',
  options: { sessionStore: store },
})) {
  // ...
}
```

Size the pool for your expected concurrent sessions, and don't share it with request-handler code that holds connections. The adapter is copy-in reference code, not maintained for production.